**Troubleshooting output from the agent-sdk-workshop Chief of Staff agent**

The entries below concern the Chief of Staff breakout in Anthropic's agent-sdk-workshop, whose agent briefs a mock startup CEO. Every change is made in `config.py`.

**A briefing states something the mock documents contradict.** The starting config does not enable the `verifier` sub-agent. Adding it is one of the workshop's suggested experiments. Enable it, run again, and see whether the agent now catches the conflict.

**The agent drafts an email straight to a board member.** Put a guardrail in the system prompt. The workshop's example forbids drafting directly to a board member, since all board communications go through the GC's assistant. It also covers the case where the agent is asked to email the board: the agent should write the draft but flag the routing.

**The briefing opens with a document the executive already knows.** Give the prompt a prioritization rule. The suggested wording is "When multiple docs are relevant, lead with the one the exec hasn't seen yet."

**A preference stated in an earlier run is ignored.** Check whether the `memory` tool is still enabled. One suggested experiment removes it on purpose, to measure how much worse the agent gets at recalling the executive's stated preferences between runs. Restore it when that test is done.

**Drafts look messier than before.** Look at the sub-agent selection. Another suggested experiment removes sub-agents entirely, leaving the agent unable to delegate to `writer`, in order to learn whether drafts suffer.